**The life of a custom access token in the Anthropic Rust SDK**

An access token is a secret that a client presents to prove it may make a request. Some companies place a gateway behind their own sign-in, and an application must then send tokens issued there. The Anthropic Rust SDK (beta) divides this work in two: your code knows how to obtain a token, and the client decides when to obtain one.

Your half is an async function handed to `credentials()` while configuring the client. Configuration in code begins at `ClientBuilder::from_env()`, adds settings such as `.base_url(...)`, and ends at `.build()?`. The listing assumes `oauth` is a `BasicClient` from the `oauth2` crate, set up with a client ID, client secret and token URL.

```rust
let http = reqwest::Client::builder()
    .redirect(redirect::Policy::none())
    .build()?;

let client = ClientBuilder::from_env()
    .base_url("https://gateway.example.com")
    .credentials(async move || {
        let request = oauth.exchange_client_credentials();
        let token = request.request_async(&http).await?;
        let access_token = AccessToken::new(token.access_token().secret());
        anyhow::Ok(match token.expires_in() {
            Some(lifetime) => access_token.expires_in(lifetime),
            None => access_token,
        })
    })
    .build()?;
```

The function performs a client-credentials exchange and wraps the result in `anthropic::credentials::AccessToken`. When the token response reports a lifetime, `.expires_in(lifetime)` records it. Otherwise the token is returned without one. Redirects are switched off on `http`, the client that makes the token request, so that the client secret is never forwarded to a different address.

The client's half needs no code from you. It caches the token and replaces it in two situations: shortly before it would expire, and after a 401 response.